An animal shelter's adoption-matching agent chats with visitors through the Claude API over several turns. To cut waiting, the developer told it to reply briefly, then replayed a fixed script of user messages. The numbers looked great: each turn finished sooner.

The script can't show the real effect. In a multi-turn agent, shorter replies change what the user sees, and so can change what happens next. A visitor who no longer gets the note about a dog's energy level might ask a follow-up question or choose a different animal. Prerecorded messages stay the same whatever the agent says, so they miss those changes.

The right measurement is an eval, a test set for quality and timing, whose user turns respond to the agent's replies. The developer runs the long-reply and short-reply versions on it and compares the outcomes.